Kwame, a data analyst learning to build integrations, wants a small working example of Claude reading and changing documents. He would rather not set up a database just to understand the idea.

The DocumentMCP example in the Claude Academy lesson on defining tools with MCP (the Model Context Protocol) suits him. It is a document management server written for version 1 of the MCP Python SDK. All documents live in memory in a simple dictionary named `docs`, where each key is a document ID and each value is that document's content. The server exposes two tools: `read_doc_contents` reads a document, and `edit_document` updates one. It starts with:

```python
from mcp.server.fastmcp import FastMCP
from pydantic import Field

mcp = FastMCP("DocumentMCP", log_level="ERROR")
```

If Kwame rebuilds it in his own project, he should install `"mcp[cli]<2"`, because that import fails on version 2.